**Q: I pictured Anthropic's own AWS principals reading and writing our EFS bucket directly. Is that what CloudFormation grants?**

No. With Enterprise Frontier Safeguards (EFS) customer-owned storage on Amazon S3 (in beta), IAM roles in Anthropic's AWS account make two calls, `sts:AssumeRole` and `sts:SetSourceIdentity`. Those calls target only the roles that this setup creates, in the AWS account that holds your bucket. The setup files, CloudFormation or Terraform, permit Anthropic's callers nothing beyond that. From there, Anthropic's work in Amazon S3 and AWS KMS runs as the setup's roles, and those roles are principals in your own AWS account.